A session `budget` in Claude Managed Agents is a hard cap on the list cost of one session, meaning one running agent instance. Its amount is given in cents, so "500" is $5. A scheduled deployment, which starts sessions on a cron schedule, can also carry a `budget` and applies it to each run separately. No cumulative cap exists per agent or per deployment. Organization and workspace spend limits set in the Console still apply on top of these session caps.